The Cowork usage graphs maintained by a site reliability engineer suddenly went flat. She cannot tell whether people lost access to Cowork or whether the monitoring data was redirected.

The Claude Compliance API separates these possibilities. `org_cowork_enabled` and `org_cowork_disabled` record Cowork itself being turned on or off for the organization. `org_cowork_agent_enabled` and `org_cowork_agent_disabled` do the same for the Cowork Agent. `org_cowork_otlp_settings_updated` records an update to the organization's Cowork OpenTelemetry monitoring export settings.

She starts with the export settings, using the type filter on the activities endpoint:

```http
GET /v1/compliance/activities?activity_types[]=org_cowork_otlp_settings_updated
```

If nothing relevant turns up, she repeats the call with the two disabled types. She continues paging until `has_more` is `false` before treating a result as complete.